Luis, a data analyst, sometimes asks the assistant in his team chat general questions and sometimes asks it to repair a script. He wants to know how it tells the two apart, and what to do when his wording is vague. With the Claude app for Slack, as Anthropic described it on December 8, 2025 in announcing the Claude Code integration (a beta research preview), the routing is automatic. When a user mentions @Claude in Slack, Claude reviews the message to determine whether it is a coding task. If it is, a new Claude Code session is created automatically. There is a manual route too: the user can tell Claude to handle a request as a coding task. For a loosely phrased message about his script, Luis says so explicitly.